Priya answers customers for a scheduling app through a live chat window, a ticket queue and a shared inbox. Her replies come out about the same size everywhere, and her chat messages run far too long.

The `/draft-response` skill in Anthropic's customer-support plugin, from the anthropics/knowledge-work-plugins repository on GitHub, drafts customer-facing replies and sets a length guideline for each channel:

- **Chat/IM:** 1-4 sentences that get to the point immediately.
- **Support ticket response:** 1-3 short paragraphs, structured and scannable.
- **Email:** 3-5 paragraphs at most, on the principle "Respect their inbox."

The skill has Claude work out the channel from the context Priya gives it. One of its quality checks before presenting a draft is that the length suits the channel, shorter for chat and fuller for email.